# Worked example: a program coordinator wants help with case notes

A coordinator at Riverbend Community Services, the fictional nonprofit in Claude Academy's example AI use policy, wants Claude to summarize case notes. Riverbend is on Claude's Team plan in this scenario.

**Step 1: classify the material.** Case notes are client-identifying information, along with names, service history, assessments and anything about minors. The example policy places that category in its "ask first" tier, meant for legitimate but higher-stakes work that typically only a few people or one team need.

**Step 2: ask before starting.** The coordinator brings the use case to the policy owner. For some programs, being identified as a client is itself sensitive, so the policy owner decides once whether client names are ask-first or off-limits for the whole organization. They agree on guardrails together and write the decision down, which spares the next coordinator from asking. Most such asks end in "yes, and here's how."

**Step 3: remove what cannot go in.** Health and disability details stay out unless the organization has the HIPAA-ready version of Claude, which exists only on Enterprise plans. On Team they are therefore excluded, and immigration status gets the same treatment. The policy owner cannot waive this for client health or disability records: entering them is on the not-permitted list, which has no exception process.

**Step 4: review the output.** A staff member reads anything AI produces before it is sent externally, published, or used to make a decision about a person. If the summary informs a services decision, a person makes that decision, because using Claude's output as the final word on a client's eligibility, benefits or services is also not permitted.

The other two hard lines hold throughout: no impersonating a real person, and no personal Claude account or other AI tool for this work.